An online course platform written in PHP wraps every Claude Opus 5.6 call in exception handling and logs each failure. Now and then a student's answer stops short, yet the failure log shows nothing for that request.

One cause to check is a safety classifier. When a classifier stops Claude Opus 5.6, the Claude API doesn't raise an error. It returns a normal response with `stop_reason: "refusal"`, so code that only watches for exceptions never sees it.

The developer should inspect the stop reason on successful responses too. To learn which area was involved, read `stop_details.category`. PHP and Java spell that field `stopDetails.category`, while C# and Go spell it `StopDetails.Category`. The field names a category only when the refusal has one, so the logging code has to cope with refusals that have no category.